An identity administrator is setting up sign-in for a third-party (3P) Claude Desktop deployment against the company's AD FS server. The application is registered there under a name that begins with `urn:`, not a web address, and he assumed he would have to register it again under a URL.

He can use the name he has. Claude Desktop v2.9939.2, released 2026-09-24, changed `inferenceIdpOidc.resource` to also accept an identifier with a scheme of its own that is not a web address, such as an AD FS relying-party identifier (`urn:…`). The value is sent exactly as written, so he copies it character for character. In existing gateway configurations, `inferenceGatewayOidc.resource` accepts the same. URLs and values without a scheme behave as before.